COBOL to modern language translation, in Anthropic's financial services guide to building autonomous AI agents, goes beyond syntax conversion to preserve business logic while modernizing architecture. Claude agents translate the code while understanding its embedded functionality, managing version control and generating test suites. The guide frames AI agents as a way to modernize COBOL systems that work but are hard to maintain, doing so gradually and without risking critical operations.